**Subdomain pages load, the main site does not**

Picture an agent on Claude Managed Agents (beta) whose web tool returns pages from `help.example.com` but nothing from `example.com`, in a session that was created without any error. This happens when the tool's `allowed_domains` names `example.com` while the `limited` environment lists just `*.example.com`. The creation check counts the bare domain as within the wildcard, though the wildcard does not actually match it. Adding `example.com` beside `*.example.com` in `allowed_hosts` covers the site and all its subdomains. An agent that needs less than that should get exact hosts.